**Questions and answers on billing, models and regions for the Claude Platform on AWS**

The Claude Platform on AWS is an Anthropic offering through which AWS customers access Claude Platform features. The answers below reflect what Anthropic stated on May 11, 2026.

*How is usage billed?*
Charges arrive on a single AWS invoice. That invoice fully retires against the customer's existing commitments.

*We have a Bedrock private offer. Can we start now and sort out discounts later?*
Anthropic asks customers in this position to contact their Anthropic or AWS account executive before getting started, so that discounts are applied correctly. Usage incurred before a Claude Platform private offer is accepted cannot receive discounts retroactively. A company that ran workloads for a week and only then accepted its Claude Platform private offer would not have the discount applied to that week.

*Which Claude models could customers use at general availability?*
Claude Opus 4.7, Sonnet 4.6 and Haiku 4.5 were available.

*What about models released later?*
Anthropic said new models would ship on the Claude Platform on AWS as they launch.

*In which AWS regions is it offered?*
Anthropic said it would be available in most AWS commercial regions. The word used was "most", not all.

*Which inference geographies does it cover?*
Anthropic said the Claude Platform on AWS would support global and U.S. inference geographies.